A travel-itinerary app tells users why a request was declined by printing the explanation text from the Claude API's refusal response. Occasionally the screen shows the word "null". The developer added a retry in the hope of getting readable text the second time, and the fields stayed empty.

This is expected behavior. A refusal is a 200 response with `stop_reason` set to `refusal`, and it has `category` and `explanation` fields. Some refusals map to no named category, and those have `null` in both fields. Retrying does not fill them in.

The app should therefore decide what happened by branching on `stop_reason`. When that value is `refusal` and the two fields are `null`, it displays a message written by the app's own team, such as "We couldn't help with that request. Try rewording it."